A software architect at an established company knows that new AI-written code is only a small part of what he is responsible for. Most of the system is older code, and he wonders whether Qodo, which uses Claude for code review and testing, planned to address it.

In Anthropic's customer story on Qodo, Product Manager Avishay Bikowsky said the company's focus moving forward was expanding how it ensures code quality, "not just in newly generated code, but across the entire codebase, including legacy and existing systems." Qodo saw three additional opportunities to use Claude in the future: continuous validation of architectural patterns, automated refactoring at scale, and proactive detection of quality risks before they reach production. These were described as future opportunities, not as features already available.